**Q: My PermissionRequest hook in Claude Code rewrites some shell commands. If the rewritten command is one I've excluded from the sandbox, does it stay sandboxed like the original would have?**

No, it runs outside the sandbox. Claude Code 2.1.328 (November 19, 2026) changed this case: when a PermissionRequest hook rewrites a shell command into a sandbox-excluded command, the rewritten command runs unsandboxed.

So the command that comes out of the hook is what matters here. If your hook can turn a shell command into one that is excluded from the sandbox, then on 2.1.328 and later that rewrite also takes the command out of the sandbox. Compare your hook's possible rewrites with the commands you have excluded.